**Self-Test: Claude API Cost-Optimization Plans**

Answer each question about the `/claude-api cost-optimize` workflow before reading the reply. A *lever* is a single change that lowers cost per completed task.

**1. A plan moves a reference document out of the `system` prompt and behind a tool. Which additional Anthropic page becomes required?**
The Preserved thinking page. It is required as soon as any lever edits conversation history, `system`, or `tools`, and this one edits both `system` and `tools`.

**2. Two levers are small. May they share a diff?**
No. Each lever has a diff to itself so that its effect can be attributed, and each diff is labelled *applied and measured*, *proposed*, or *needs an eval*.

**3. A lever was ruled out because the project's platform does not offer it. Does the report mention it?**
Yes. It belongs among the levers skipped, with platform availability as the reason. Every deliberate omission is explained there, which spares the next person from arguing the same point again.

**4. Which publications stand behind the workflow's measured results?**
There are two, both from Anthropic: the platform guide "Optimizing for cost and intelligence" and the cookbook "Cost optimization on the Claude API".

**5. Where can a developer run the complete workflow as an example?**
In that cookbook, at `https://platform.claude.com/cookbook/cost-optimization-cost-optimization`.

**6. The cookbook shows a client-side prune of history. Is its recipe enough to decide whether the edit is valid?**
No. The prune recipes in the cookbook and in the cost guide do not account for preserved thinking, and the Preserved thinking page governs which history edits are valid.